**Q: We haven't fixed our harness yet, but I want visibility into real traffic this week. What's safe to ship on the Claude API?**

Ship the preserved-thinking header and leave the `drop_block`/`error` field unset. Preserved thinking ties each thinking block to the system prompt, tools and messages before it. With the header alone, mismatches come back as `thinking_mismatch_allowed` entries, so logging them reveals your history edits while the model receives the same input. Keep the field out of production: it enforces the check on every request carrying it, and each conversation that breaks today immediately loses reasoning or fails. On the 5.6 models, Claude Fable 5.2, Claude Mythos 5.2 and (on the Claude API, Vertex and Foundry) Claude Mythos 5.1, enforcement is the default, so a mismatch still returns a 400.